Admitting or denying people and adjusting waiting room settings in a Zoom Meeting SDK app calls for `GetMeetingWaitingRoomController()`, which gives an `IMeetingWaitingRoomController`. Reading the user list, renaming or removing someone, and working with roles calls for `GetMeetingParticipantsController()` and its `IMeetingParticipantsController`. Panelists and other webinar-specific controls belong to `GetMeetingWebinarController()` and `IMeetingWebinarController`. The singleton hierarchy guide bundled with the Zoom plugin in anthropics/knowledge-work-plugins marks these people-management controllers as cross-platform.